Claude Security, a vulnerability scanner from Anthropic, became available inside Claude Code as a beta plugin, as announced in a changelog entry dated Jul 22, 2026 and titled "Vulnerability scanning in Claude Code." The entry described three jobs for the plugin: it finds vulnerabilities, it verifies them, and it then drafts patches. Applying those patches is left to the user.